**Q: I've spent too many evenings pasting AI output into templates and fixing the formatting. What does Claude Cowork actually give me at the end of a task?**

Anthropic's product guide for Claude Cowork calls the output "real deliverables." These include Excel files with working formulas, PowerPoint decks and formatted documents, and the guide says you can hand them off without reformatting. If a spreadsheet or a slide deck needs more work afterward, it can be opened and refined further: spreadsheets in Claude for Excel, and slides in Claude for PowerPoint.